# Letter to a new teammate: empty thinking blocks on Claude Sonnet 5.6

Welcome aboard. In your first debugging session you will see Messages API responses from Claude Sonnet 5.6 that begin with a `thinking` block holding a signature and no text. Nothing is broken. That is the default, and it conceals both the model's reasoning and the progress updates that it writes between tool calls.

Any response can start this way, so please keep three habits.

Look at each block's `type` before reading it. Code that grabs `content[0].text` fails as soon as a `thinking` block occupies the first position.

Leave the blocks alone inside a tool-use loop. Every `thinking` block is passed back exactly as it arrived. The empty ones look disposable, but they go back too.

Read the stop reason on every call. Thinking counts toward `max_tokens`, so Claude Sonnet 5.6 can use up the limit and end with `stop_reason: "max_tokens"` before any text exists. Our Java and PHP colleagues know the parameter as `maxTokens`, and the C# and Go SDKs call it `MaxTokens`. Thinking is billed as output as well, which matters when you compare usage numbers with what appeared on screen.

Sooner or later someone will want those blocks to contain words. Set `display` in the thinking configuration to `"summarized"` or `"updates"`; the latter needs the `thinking-display-updates-2026-08-18` beta header. The field is `display_` in Ruby and `Display` in C# and Go. After that, the interface should show `text` blocks and non-empty `thinking` blocks in the sequence in which they come in. You can also ask for progress updates in the prompt.